**`analytics.usage.list` and `analytics.cost.list` in the Python SDK**

`client.beta.organization.analytics.usage.list(...)` calls `GET /v1/organizations/analytics/usage`, which reports token counts by type. Its sibling `client.beta.organization.analytics.cost.list(...)` calls `GET /v1/organizations/analytics/cost`, which accepts the same filters, dimensions, and time buckets. Both belong to Claude Platform's beta Usage and Cost Analytics API. Dimensions are read from `row.group`, and metrics from `row.usage` or `row.cost`.

```python
client = anthropic.Anthropic()

rows = client.beta.organization.analytics.usage.list(
    starting_at="2026-09-01T00:00:00Z",
    ending_at="2026-09-08T00:00:00Z",
    group_by=["model"],
)

for row in rows:
    print(row.group.model, row.usage.total_tokens)
```